**Odd one: my login manages memory stores in Terraform without trouble, yet it can't even read an `anthropic_skill`. Why the difference?**

The role requirements differ by resource. With the Anthropic Terraform provider on the Claude API, a login needs no developer role for Claude Managed Agents memory stores (`anthropic_beta_memory_store`) and memories (`anthropic_beta_memory`), both of which call beta APIs. Skills are stricter: a login needs at least a developer role for them, even for reads. Your symptoms match a lower role, such as user or billing.

Switching to a personal key scoped to a workspace won't get around this. That key is limited by your role as well, including on skills and on reading environments.